Short-lived tokens or a long-standing secret: that is the choice when setting up Anthropic's `ant` command-line tool for Claude API work on a laptop. If you want nothing static to keep track of, a browser sign-in trades your login for a short-lived token and saves it as an OAuth profile, and the command for that is `ant auth login`. If a fixed key suits you better, export it under the name `ANTHROPIC_API_KEY`. Browser sign-in is meant for development on your own machine, so CI jobs, servers and containers use Workload Identity Federation instead.